A developer wiring up OAuth for Zoom Phone, calling Phone APIs, receiving webhooks or Smart Embed events, launching calls through URI schemes, building a CRM or CTI dialer, or automating call handling needs background reference once the task has been routed to a phone workflow. The partner-built Zoom plugin in Anthropic's knowledge-work-plugins repository supplies that reference as a skill named `build-zoom-phone-integration` (`/build-zoom-phone-integration`).